**What is the VideoDB thing in the Claude marketplace?**

VideoDB is a connector listed in the Claude marketplace at claude.com/marketplace/plugins/videodb-connector. It lets Claude understand both what is said in a video and what is shown, find the moments that match a request, and turn those moments into playable clips that can be shared. There are two starting points: a public video link, or a video already stored in your VideoDB library. The listing sums it up this way: "Watch, search and edit videos with Claude. Find moments by what's said or shown, then turn them into shareable clips."